The WebSockets preflight runbook in the Zoom plugin, a partner-built Claude plugin in the anthropics/knowledge-work-plugins GitHub repository, has eight numbered parts. The first five are checks taken in order: OAuth token generation, subscription configuration, connection URL and auth, runtime reliability, and event processing semantics. Three more parts follow: quick probes with copy/paste validation commands, a fast decision tree that links symptoms to causes, and a guardrail on choosing between WebSockets and webhooks.